**Migrating from Claude Sonnet 5.5 to Claude Sonnet 5.6. We use `between_tools` to keep latency down. Will it carry over?**

It will not. Thinking is always on for Claude Sonnet 5.6, so the Claude API rejects `"between_tools"`, the type that turns thinking off on Claude Sonnet 5.5. The 400 error says that `"thinking.type.between_tools"` is not supported for this model, then goes on to advise `"thinking.type.adaptive"` and setting `output_config.effort` to `"low"` to minimize thinking.

Thinking can add cost and latency, so begin the migration at `low` effort to limit both. Leave out `thinking`, or send adaptive thinking explicitly:

```json
"thinking": {"type": "adaptive"},
"output_config": {"effort": "low"}
```